A furniture retailer's developer has a support chatbot prototype running on the Claude API, and the only test so far is a few colleagues saying it "seems good." Nobody can tell whether a prompt change helped or hurt.

Anthropic's guidance for a Claude customer support chatbot puts measurement before building: sit down with the support team, define success criteria, and write detailed evaluations that have measurable benchmarks and goals. Two groups of criteria belong in the plan. One group scores how well Claude performs its tasks, such as interpreting inquiries, staying on topic and escalating to a human. The other group scores business impact, such as deflection rate (inquiries handled with no human involved), customer satisfaction score and average handle time. For the retailer, that means agreeing on numbers with the support team, for example 95 percent escalation accuracy and a satisfaction score of at least 4 out of 5.